**Selecting text without dragging in Claude Code fullscreen mode**

Selecting a passage in Claude Code's fullscreen mode can be done with two clicks in place of a mouse drag. The first click marks the beginning, and a second click with Shift held marks the end. Support depends on the terminal, which has to hand those clicks on to Claude Code. Version 2.1.345 (December 10, 2026) introduced this as Shift-click selection.